To turn a streamed Claude tool call into usable arguments, collect the string fragments for the `tool_use` block and parse the combined JSON after receiving `content_block_stop`. The fragments are the `partial_json` values of `input_json_delta` deltas. Pydantic is one library suited to partial JSON parsing. A developer who wants to see parsed `input` as it grows, before the block ends, can get that from the streaming helpers in Anthropic's Python and TypeScript SDKs.